**Q:** I have a dozen workspaces on Claude Platform on AWS to put under CMEK. Please tell me adding and attaching keys isn't Console-only.

**A:** It can be scripted. Adding and attaching a customer-managed encryption key (CMEK) on Claude Platform on AWS can go through endpoints instead of the Claude Console, and those endpoints are listed in the platform's IAM actions documentation. The permissions to know are `aws-external-anthropic:RegisterKey` for adding a key, and `aws-external-anthropic:UpdateWorkspace` or `aws-external-anthropic:CreateWorkspace` for attaching one, plus `kms:DescribeKey`, `kms:Encrypt` and `kms:Decrypt` on the key. Review the key-to-workspace mapping before you run anything, because attaching a key can't be undone and the Default Workspace isn't eligible.